**The `pr-summary` skill pattern in Claude Code**

`pr-summary` is an example Claude Code skill that summarizes a pull request from live GitHub CLI (`gh`) data.

```yaml
---
name: pr-summary
description: Summarize changes in a pull request
context: fork
agent: Explore
allowed-tools: Bash(gh *)
---

## Pull request context
- PR diff: !`gh pr diff`
- PR comments: !`gh pr view --comments`
- Changed files: !`gh pr diff --name-only`

## Your task
Summarize this pull request...
```

`context: fork` runs it in a forked subagent, with `agent: Explore`, and `allowed-tools: Bash(gh *)` pre-approves `gh` commands. The three `` !`...` `` commands execute first, and their output is inserted into the prompt before the task instructions reach Claude.